**What did testing show for the Opus advisor checkpoint?**

*I heard it adds 7 to 10 points. Will I see that across all my traffic on a `claude-opus-5` executor?*

Don't expect it on a mix of tasks. The checkpoint is a system prompt addition for the advisor tool (beta, Claude API) that makes an Opus executor consult the stronger advisor model on design questions and before its first state-changing action. Anthropic tested a close variant on Opus: pass rates rose roughly 7 to 10 percentage points, but on tasks where Opus had been under-calling. On tasks whose first action needs no planning, it led Opus to over-call. Across a mixed workload, the net result was roughly flat. The rule's exemption for read-only commands was written after those measurements.